A product manager at a language school is specifying an Android app in which teachers run Zoom lessons and students attend them. He asks the developers how the app tells the two groups apart, and where that setting is looked up.

The setting is `ZOOM_ROLE`. According to the Android Meeting SDK reference in the Zoom plugin, kept in Anthropic's knowledge-work-plugins GitHub repository, it is a required variable that sets the signature role. It has two values:

```bash
export ZOOM_ROLE="0"   # attendee
export ZOOM_ROLE="1"   # host
```

Unlike the SDK key, which comes from Zoom Marketplace, or the meeting number, which can come from an invite, this value comes from the app's business logic. The school's own rules decide it, so his specification has to say that teachers get `1` and students get `0`.